A product manager new to health software is puzzled that nurses distrust her team's AI feature even though it tests well. She asks where trust begins.

Seth Hain, SVP of R&D at Epic, the company behind MyChart, told Anthropic that trust in clinical AI has multiple layers, and he named this one first: clinicians and health systems need to trust that you truly understand their needs. Epic's method is what it calls immersion, which it has long required of its developers. They go on-site, in person, and spend time "at the elbow with clinicians and staff." The goal, as Hain described it, is a step-by-step understanding of workflows, including where the software fits and where human interactions take place.